**What files need to exist before the final concatenation step of the clinical-trial-protocol skill will run?**

Step 5 ("Concatenate Final Protocol") of the clinical-trial-protocol skill in Anthropic's anthropics/healthcare repository lists five required files, all in the `waypoints/` folder where the skill keeps the output of each step:

- `waypoints/intervention_metadata.json`
- `waypoints/02_protocol_metadata.json`
- `waypoints/02_protocol_foundation.md`
- `waypoints/03_protocol_intervention.md`
- `waypoints/04_protocol_operations.md`

One of them carries an extra condition: `02_protocol_metadata.json` must show `step_4_status: "completed"`. The two JSON files hold metadata that Step 5 updates at the end, and the three markdown files hold the protocol sections written in Steps 2, 3 and 4, which get joined into the final document.